Pattern 40 of the math-olympiad plugin's verifier patterns, "One-line-proof-too-clean", has a verifier state a proof's key step as a fully general lemma and attack it with a 2×2 counterexample. It also says what to do with one particular outcome. If the general lemma turns out false while the specific conclusion survives numerically, hidden structure is present. The verifier should find that structure, since the real proof runs through it and not through the false lemma.